**Q: I expected `types/claude-code.d.ts` in the Claude Code mods folder to give me typed inputs for each tool, such as `file_path` on Read. It does, doesn't it?**

It doesn't. The file `types/claude-code.d.ts`, under `mods/` in anthropics/claude-code, holds no tool table, so a tool's input is untyped there. A hook in a mod (a Claude Code plugin whose behaviour lives in a hooks module) that reads a field such as a Read's `file_path` narrows it itself.

The file is generated, and its text is byte for byte the same as the declarations embedded in the engine. The mods' TypeScript is typed against these plugin API declarations through `import type … from 'claude-code'`.